Back in August 2026, a producer at a podcast network began bringing his personal Claude data into a company workspace and abandoned it halfway. Now the network's show-notes tool cannot find his saved instructions. The Compliance API's user preferences endpoint, `GET /v1/compliance/organizations/{org_uuid}/user_preferences` (in beta, Claude Enterprise organizations only), withholds both `conversation_preferences` and `cowork_global_instructions` for a member who started moving personal account data into an organization before September 1, 2026 (UTC). An unfinished move counts. It also counts whether or not a domain claim, the request to move data or start fresh, was involved, and whichever organization received it, including one outside the network's parent organization. The tool will see him omitted by default, or listed with two `null` values when it passes `include_unset=true`.